An IT coordinator at a machine shop gets partway through linking the company's business system to Claude and hits a screen that the instructions didn't mention. He asks Claude what to click next.

In the Claude for Manufacturing plugin, the `known-systems.md` reference file limits what Claude may say. It holds a table of setup steps for the four supported connectors (Microsoft 365, Oracle NetSuite, Infor M3 and Autodesk Fusion) and tells Claude: "Never describe a setup step that is not in this table." That rules out phrases like "install it from the connector directory" or "sign in and authorise," and any service name that the table doesn't list. Where a row calls something unconfirmed, Claude is told to say it is unconfirmed. For a step the table lacks, like the coordinator's, Claude is told to say the step is not documented there and to point him to the vendor's own setup guide.